Test requests are how you verify that one user profile is working for your whole application under Enterprise Frontier Safeguards (EFS) on Claude Platform. Their timing is specific: send them after the user profile has been approved and before any real traffic. Then look in your bucket, the one you hold and use with this profile, and check that new objects appear there.